Support engineers on Hana's team ask Claude to draft bug reports all day, then copy each draft into the ticket tracker themselves. Hana counts dozens of these copy-and-paste trips a week and wants Claude to file the tickets directly.

Her case matches the Claude Enterprise connector option of write access phased in with sign-off. A connector gives Claude access to an application such as the tracker, and write access lets Claude change it. The option fits when two things are true: the group's workflow clearly needs Claude writing into the system, as with filing tickets or updating pages, and the group's risk owner is comfortable with it.

The order matters. Hana's group starts read-only like every other group. It receives write access once the need has shown itself and the risk owner, who is accountable for that risk, has signed off.